**Q: Is Claude's Apple Foundation Models integration generally available for any model yet? Which API does it use?**

It is in beta on every model, with no exceptions, so choosing Claude Sonnet 5 or Claude Opus 5.6 does not change its status. On the Claude API, the integration is supported through the Messages API, listed as beta for all models. In practice you use it through the Claude for Foundation Models Swift package, which needs Xcode 27 and iOS 27, macOS 27, visionOS 27 or watchOS 27, all in beta as well. Plan for the possibility that the package's APIs change during the beta.